A paralegal at a small firm is writing a cheat sheet for colleagues who keep forgetting how to open, find, change and finish client files in their AI tooling. The firm uses the ai-governance-legal plugin from Anthropic's claude-for-legal repository, whose matter-workspace skill handles all of it with five subcommands. A slug is the short name that identifies a matter.

```
/ai-governance-legal:matter-workspace new <slug>
/ai-governance-legal:matter-workspace list
/ai-governance-legal:matter-workspace switch <slug>
/ai-governance-legal:matter-workspace close <slug>
/ai-governance-legal:matter-workspace none
```

The `new` subcommand creates a workspace, runs a short intake and writes `matter.md`. With `list`, the user sees matters with their status and an active flag. `switch` sets the active matter, and `close` archives one. The last, `none`, detaches from any active matter so work happens at practice level only. The skill's argument hint summarizes the syntax as `<new | list | switch | close | none> [slug]`.